Customer-managed encryption keys (CMEK) have two prerequisites that an organization should settle before attaching a key. The first is turning on the Compliance API, whose Activity Feed delivers audit events. The second is confirming that Anthropic has approved the organization for Access Transparency, the feature that records human views of covered content by Anthropic personnel. An organization that lacks either one risks having Anthropic refuse to attach the key.